**Test plan: a resilient stream client for Claude Managed Agents (Python SDK, beta)**

*Scope.* The client under test follows a Claude Managed Agents session through its event stream and must survive a dropped connection.

**Case 1: gap recovery.** Close the stream while the agent works, then reconnect. A new stream does not replay earlier events, so the client must open it, list the full event history to collect seen event IDs, and then tail live events. It passes if the events emitted during the gap are obtained from the history.

**Case 2: call order and duplicates.** Check the code against this shape:

```python
with client.beta.sessions.events.stream(session.id) as stream:
    history = client.beta.sessions.events.list(session.id)
    seen_event_ids = {past_event.id for past_event in history}

    for event in stream:
        if event.type == "event_start" or event.type == "event_delta":
            continue
        if event.id in seen_event_ids:
            continue
        seen_event_ids.add(event.id)
```

The `list` call sits inside the `with` block, where the stream is already open and buffering. An event present in both history and stream is skipped by ID, and each new ID joins the set. The types `event_start` and `event_delta` are ignored because delta previews (text shown during generation) aren't enabled on this connection.

**Case 3: unanswered async tool calls.** For a session with async tools, disconnect while a call waits for the application's answer. Deduplication alone does not pass this case. The client must also find the waiting calls in the history and answer them.

**Case 4: errors.** A session reports errors as `session.error` events. Feed the handler one event with an `error` field and one without:

```python
error_message = event.error.message if event.error else "unknown"
print(f"\n[Error: {error_message}]")
```

The first prints the message and the second prints `unknown`. In both runs the client stops reading the stream.